**What the "HIPAA configured" label can't tell you**

The **HIPAA configured** label in Claude Desktop is identical under two different setups. One is the unified HIPAA configuration, an organization setting on Claude Enterprise plans. The other is the earlier HIPAA configuration for Claude Code (local mode) and Cowork (local mode), which some organizations have instead. Because the label doesn't change between them, it doesn't confirm that the unified configuration is applied. Confirming that takes an Owner looking under **Organization settings > Data and privacy**.